# Questions about how PR Steward handles review feedback

PR Steward is an agent that pushes fixes to open GitHub pull requests, in public beta on Team and Enterprise plans. Its response to feedback depends on where the feedback comes from.

**How is PR Steward related to Code Review and Claude Approvals?**
All three are Claude Ship agents. Code Review produces findings on a pull request, Claude Approvals appears as a check, and PR Steward works on what commits can resolve.

**What happens when a person leaves a review comment?**
If the comment asks for a small, specific change, PR Steward attempts it and replies to the comment.

**Why did a reviewer get a reply with no commit?**
PR Steward can answer without pushing when the request is large or concerns the design.

**Which Code Review findings does it take on?**
It works on the findings that Code Review marks **Important**.

**What about findings from other review bots?**
For bots other than Code Review, PR Steward works on lint findings and bugs.

**Will PR Steward clear the Claude Approvals check?**
That depends on what the check is waiting for. When a commit can fix the cause, as with open Code Review findings, PR Steward works on it. When the check is waiting for people's approvals, PR Steward leaves it as it is.

**Reviewers had already approved, so why is the check asking again?**
The Claude Approvals check can ask for approvals again after PR Steward pushes a commit to the pull request.